**Announced write and inline write when logging a call**

Two things are written to HubSpot when a call includes an unknown attendee: a new contact and the call activity. The user's explicit "log this call" request covers the activity, so that write goes ahead inline. The contact creation gets an announcement to the user ahead of the write. Anthropic records this distinction under the approval gate step in `log-call-happy-path.md`, the log-call worked example for the crm-autopilot skill of the small-business plugin.